**Q: After a Claude API fallback, how can I tell whether the request ran in fast mode? I stream responses and was planning to log the speed of whichever model finished.**

The field to read is `usage.speed`, which shows the speed that ran. Streaming limits what it can tell you, though. In a stream, `usage.speed` holds the value it had in the first event and does not update afterward. If a fallback model takes over later in the stream, no field reports the speed at which that model ran.

Your log can therefore record the value from the start of the stream, but it shouldn't label that value as the speed of a fallback model that stepped in partway through.